**Q: With several tabs open, how does a browser action in the Claude API beta know which one it should work on?**

It uses the `tab_id` field of its input. The `find`, `form_input` and `get_page_text` actions of the beta browser toolset each accept `tab_id` as an optional field, typed as a string or null, that names the tab to act on. When the field is omitted, the action defaults to the active tab. Tab choice matters for `form_input`, because its target is an element reference from an earlier `read_page` or `find` result, and such references are scoped to the tab that produced them.